# Prompts in the Model Context Protocol: the two client requests

Version 2026-07-28 of the Model Context Protocol (MCP) specification gives a client two methods for working with a server's prompts. One discovers them and the other retrieves a single one.

Discovery is `prompts/list`, typed as `ListPromptsRequest`. A client sends it to ask which prompts and prompt templates the server has. The request is paginated, and its `params` member is required and has the type `PaginatedRequestParams`.

Retrieval is `prompts/get`, typed as `GetPromptRequest`. It is a JSON-RPC request, meaning a message that expects a response, and it has four members: `jsonrpc` set to `"2.0"`, an `id`, `method` set to `"prompts/get"`, and `params`. The `params` object cannot be left out, and its type is `GetPromptRequestParams`:

```typescript
interface GetPromptRequestParams {
  _meta: RequestMetaObject;
  inputResponses?: InputResponses;
  requestState?: string;
  name: string;
  arguments?: { [key: string]: string };
}
```

Two of these fields are mandatory. `name` identifies the prompt or prompt template, and `_meta` is a `RequestMetaObject`. The other three, `arguments`, `inputResponses` and `requestState`, are optional.

When the server returns the prompt, it does so in a `GetPromptResult`. That object must contain a `resultType` string and a `messages` array. It may also contain a `description` of the prompt and a `_meta` of type `ResultMetaObject`, and keys beyond those four are allowed.

Each element of `messages` is a `PromptMessage`, which describes one message returned as part of the prompt. Both of its fields are required: `role`, of type `Role`, and `content`, of type `ContentBlock`. The type resembles `SamplingMessage`, with the addition that a `PromptMessage` can embed resources from the MCP server.